**DNSChecker and a Pending domain in Claude**

DNSChecker (dnschecker.org) is one tool for looking up a domain's TXT records when Claude domain verification for single sign-on (SSO) stays Pending after DNS has propagated. Confirm that a record beginning with `anthropic-domain-verification-` appears at the root, meaning for `yourdomain.com` and not for `www.yourdomain.com` or another subdomain. If no such record appears, it may have been added at the wrong host, or it may not have propagated yet.